A page built in chat or Cowork, like one built in Claude Code, is labeled `code` in the Claude Compliance API if it was not made from an Artifact type. An Artifact made from a built-in type carries that type: Claude Sheets is `claude_sheets`, Dashboards is `claude_dashboards`, Motion is `claude_motion`, a design system is `claude_design_systems`, Design is `claude_design`, Slides is `claude_slides`, and Claude Docs is `claude_docs`. A built-in type not yet named appears as `other`. `GET /v1/compliance/apps/code/artifacts` returns this label in `artifact_type`.